An appliance retailer wants customers to show a broken dishwasher to support staff on camera from the website, and the engineer assigned to it needs the order of operations. The Zoom plugin, a partner-built Claude plugin in Anthropic's knowledge-work-plugins repository, describes this as the Video Client Runtime in its Contact Center web reference, "Web Lifecycle and Event Model". The lifecycle has four steps:

1. Create the client.
2. Initialize it with an entry identifier and optional metadata.
3. Start video.
4. Handle the `video-start` and `video-end` events.

Creating and initializing are separate steps, and both come before video starts. Only the metadata is marked optional, so the engineer supplies the entry identifier and can leave metadata out. He also writes two event handlers, one for `video-start` and one for `video-end`, to finish the sequence.